**AWS SigV4 signing for Create Session**

SigV4, the AWS request-signing scheme, authenticates Create Session calls (POST `/v1/sessions`, the beta Claude Managed Agents endpoint) on Claude Platform on AWS. It takes the place of the `Authorization: Bearer $ANTHROPIC_API_KEY` header that the request to `api.anthropic.com` uses. With curl, two options do the work together: `--aws-sigv4` supplies the provider string with the region, and `--user` supplies the access key ID and secret access key separated by a colon.

```bash
--aws-sigv4 "aws:amz:$AWS_REGION:aws-external-anthropic" \
--user "$AWS_ACCESS_KEY_ID:$AWS_SECRET_ACCESS_KEY"
```